Switching the inference provider for Claude Desktop on 3P to Claude Platform on AWS in the Enterprise Admin Console wipes the existing model settings. This happens with every authentication method, helper scripts included, so admins re-enter what they want to keep and revise permission policies that select models. Unless the credential kind is **Helper script**, the connection also requires one or more complete model IDs, for example `claude-sonnet-5-5`. Those IDs go under **Models**.